**The 1-hour cache TTL as an alternative to Claude's default**

The 1-hour cache TTL is the extended lifetime that Claude API prompt caching offers for cases where the default is too short. By default an entry has a minimum lifetime of 5 minutes, and each use of the cached content refreshes it. The longer option fits, for example, requests that produce long responses, where the next request might not start until the 5-minute lifetime has already elapsed.